**`logging.basicConfig` and bash tool audit records**

`logging.basicConfig` sets up Python's logging, which an application can use to audit the commands Claude requests through the bash tool:

```python
logging.basicConfig(level=logging.INFO, format="%(asctime)s %(message)s")
```

With this setup, records go to `stderr` by default. Keeping them requires pointing them at a file or a logging pipeline. Each record should also carry whatever links it to the request in the application, such as the end user and the `tool_use_id`, the ID that ties a `tool_result` to Claude's `tool_use` block.